Paperwork is the first group in the onboarding checklist of hiring-screener, a skill in Anthropic's Small Business plugin. It lists the offer letter, the employment agreement, the country's right-to-work and tax-withholding forms, direct deposit, an emergency contact, any policy acknowledgments, and role-specific items such as a driving record consent for a driving role or certification copies where the work requires them. For the US, the forms are the I-9 with supporting documents and the W-4 with its state equivalent. Elsewhere, local equivalents are substituted according to `Country` in the `## Business context` block.